**Will `/clear` make Claude Code forget my project's rules?**

I'm nervous about running it. I spent a while getting Claude to follow our conventions and don't want to begin again from zero.

**Answer:** Project memory survives. The `/clear` command starts a fresh conversation while keeping that memory, because the lasting context lives in `CLAUDE.md`, the plain markdown file that holds your project's commands, conventions and constraints. The chat history isn't what carries it. If a convention you care about has only come up in conversation, add it to the file before clearing, either by opening `/memory` to edit it directly or by asking Claude to "remember" the rule. After that, use `/clear` whenever you switch tasks.